**Anthropic's sales plugin with and without connectors: a comparison**

A connector links Claude to a tool that a sales team already uses, such as its CRM, email or calendar. In the sales plugin from Anthropic's knowledge-work-plugins repository, connectors are optional, because every skill works without any of them. What changes is where the input comes from and, for some tasks, who carries out the final step.

| Task | Nothing connected | Tools used when connected |
|---|---|---|
| Call summary and follow-up | Pasted notes or a transcript | Call recorder, email, CRM, chat |
| Pipeline review and forecast | An uploaded pipeline export | CRM |
| Account research | Web search and the user's context | Data enrichment, CRM |
| Call prep | A description of the meeting | Calendar, CRM, email, call recorder |
| Outreach drafts | Web search and the user's context | Email, CRM, sales engagement |
| CRM updates | A checklist to apply by hand | CRM |
| Meeting booking | A draft invite that the user sends | Calendar, CRM |

For the first five tasks, the unconnected column describes an input: something pasted, uploaded or described, or web search combined with the user's context. For the last two it describes an output that the person acts on, either the checklist or the draft invite. The CRM appears in all seven rows of the connected column.

The plugin's README also states how an unconnected skill reports on itself: "With nothing connected, a skill says plainly what it used and what it could not see."